The "suggest a gift" button in an online toy store sometimes spins far past five seconds, even though the PHP code put `'timeout'` into the Claude client's `requestOptions:`. The developer has checked the spelling twice.

The spelling is fine. The Claude API PHP SDK doesn't enforce the `'timeout'` option, so setting only that changes nothing. The limit has to live on the HTTP client that sends the request, which the SDK calls the transporter. Create a Guzzle client with its own timeout, in seconds, and pass it as `'transporter'`:

```php
use Anthropic\Client;
use GuzzleHttp\Client as GuzzleClient;

$client = new Client(requestOptions: [
    'transporter' => new GuzzleClient(['timeout' => 5.0]),
]);
```

The five seconds apply to each attempt. A timed-out attempt is retried, with `'maxRetries'` at 2 by default, so the button's total wait can still be longer than five seconds.